**Running the `customer-zdr-eligibility` prompt**

This Claude Code prompt produces the code that checks which of your customers ("end customers") are eligible for zero data retention (ZDR) on Claude Platform. Run `claude update` first, then enter the prompt in the repository that builds your requests:

```text
/claude-api customer-zdr-eligibility
```

It doesn't work with telemetry off, or when Claude Code runs through a cloud platform or a Claude apps gateway. Don't paste end-customer names or Anthropic's eligibility list into Claude Code.